**Decision guide: does this request call for kicad-checks?**

PCB Checker for KiCad, a plugin in the Claude marketplace, contains two parts: kicad-checks and Pagespool for KiCad, the latter being the part that connects to api.pagespool.com. The description of kicad-checks names the situations in which it is meant to be used, and they can be turned into a short set of questions.

*Is a KiCad board or schematic about to be checked?* If so, kicad-checks is meant to be used beforehand.

*Is someone getting ready to order a PCB (printed circuit board)?* That is another listed trigger, and again the component is intended to come in before the order.

*Has someone asked about DRC or ERC findings?* DRC stands for design rule check and ERC for electrical rule check. Questions about their results from a KiCad design fall within the scope of kicad-checks. This fits the plugin's listing as a whole, which states that Claude runs KiCad's own rule checks and then explains what to fix and where to find it.

*Is the question about Gerber files, drill files or a parts list from a KiCad design?* These are also named as occasions for using kicad-checks.

A yes to any one of these questions matches a use that the component's description lists.